A refusal partway through the response, meaning that a Claude model began producing output and then declined, is always billed on Claude Platform. The refusal category, reported in `stop_details.category`, makes no difference in this case. The charge has two parts: the request's input, and the output generated up to the point of the refusal. Both are priced at the rates of the model that ran the request, and the rule holds on every platform.